The data team's lead notices Amazon Bedrock charges on her team's bill from a new hire who belongs to no team group yet. The administrator had written Claude apps gateway policies for `team-platform` and `team-data`, each limited to a model id mapped to that team's application inference profile, and nothing else.

That configuration leaves a gap. A developer who matches no policy gets every model in the gateway's catalog, so they can bill any team's profile. A final catch-all under `managed.policies` in `gateway.yaml` closes it:

```yaml
managed:
  policies:
    - match: {groups: [team-platform]}
      cli: {availableModels: [platform-claude-opus-4-8], enforceAvailableModels: true}
    - match: {groups: [team-data]}
      cli: {availableModels: [data-claude-opus-4-8], enforceAvailableModels: true}
    - match: {}
      cli: {availableModels: [claude-opus-4-8, claude-sonnet-4-6], enforceAvailableModels: true}
```

With `match: {}` in place, unmatched developers can use only `claude-opus-4-8` and `claude-sonnet-4-6`, and the team-specific ids are off their list.